**Q: My Go program already loads AWS credentials at startup for other services. Can I hand those to the Anthropic SDK's AWS client so that it signs with them?**

You can, starting with version 2.23.0 of the Anthropic Go SDK, released 2026-12-16. That release added the `AWSCredentials` field to `aws.ClientConfig`. Its purpose is to sign requests with AWS credentials that the program has already loaded, which is your situation, so set that field when you configure the client.

The same version brought a related AWS change on the API side: it added IAM user and root user caller types for Amazon Bedrock. Projects on 2.22.0 (2026-12-14) or earlier need an upgrade to get either addition.